# Worked example: Claude Security scans on Google Cloud's Agent Platform

An administrator wants the Claude Security Plugin's GitHub Action to send its model requests through Google Cloud.

She picks a project, knowing that the job's role can call any model or endpoint in it, and enables the `iam`, `cloudresourcemanager`, `iamcredentials`, `sts` and `aiplatform` APIs. In Model Garden she enables Claude Fable 5.2, Claude Sonnet 5 and Claude Opus 4.8 for her `vertex_region`; regional endpoints serve only older models. Before Fable, she accepts Google's Advanced AI Safety Addendum and turns on prompt-response sharing with Anthropic. She confirms that the organization policy constraint `constraints/vertexai.allowedPartnerModelFeatures` does not allow `web_search` for the project.

Next comes a Workload Identity Pool with a GitHub provider. Its issuer is `https://token.actions.githubusercontent.com`, its mapping is `google.subject=assertion.sub,attribute.repository_id=assertion.repository_id`, and its attribute condition tests `assertion.repository_id` against the repository's numeric ID, `<repo-id>`. On a new service account she grants `roles/iam.workloadIdentityUser` to `principalSet://iam.googleapis.com/projects/PROJECT_NUMBER/locations/global/workloadIdentityPools/POOL/attribute.repository_id/<repo-id>`.

She avoids `roles/aiplatform.user`, which can also run code in the project, and binds a custom role:

```bash
gcloud iam roles create claudeSecurityPredict --project=PROJECT_ID \
  --title="Claude Security plugin" --permissions=aiplatform.endpoints.predict --stage=GA
gcloud projects add-iam-policy-binding PROJECT_ID \
  --member="serviceAccount:SERVICE_ACCOUNT_EMAIL" \
  --role="projects/PROJECT_ID/roles/claudeSecurityPredict"
```

Finally she creates `GCP_WORKLOAD_IDENTITY_PROVIDER` (the provider's full resource name) and `GCP_SERVICE_ACCOUNT` (the account's email address), adds `id-token: write` to `permissions`, and uses these steps. The `if` line skips sign-in for branches in other repositories, such as forks.

```yaml
      - uses: google-github-actions/auth@v2
        if: github.event.pull_request.head.repo.full_name == github.repository || !github.event.pull_request
        with:
          workload_identity_provider: ${{ vars.GCP_WORKLOAD_IDENTITY_PROVIDER }}
          service_account: ${{ vars.GCP_SERVICE_ACCOUNT }}

      - id: claude-security
        uses: anthropics/claude-plugins-official/plugins/claude-security
        with:
          use_vertex: "true"
          vertex_project_id: your-project-id
          vertex_region: global
          default_sonnet_model: claude-sonnet-5
          default_opus_model: claude-opus-4-8
```